**The 250-commit limit and impersonation in pr-review-crew**

GitHub lists at most 250 commits for a pull request, and one person can pass as another when authorship is read from a commit's author and committer as GitHub links them. Both limits matter in Anthropic's pr-review-crew quickstart, where committers are barred from counting as approvers and those GitHub-linked identities are how committers are recognized. The check that relies on this information is `review-crew / people`.